# Review comments on a team guide to Claude Code `/usage`

A teammate drafted an onboarding note for a company on the Team plan. Each draft line is followed by its correction.

> "If `/usage` says `rate limited until 3:14am`, stop working until then."

That message concerns only the request for plan limits, which Claude Code can't make again until that time. Work with Claude is not limited by it. Pressing `r` before then repeats the message, and pressing `r` afterward fetches fresh data.

> "The usage bars are always live."

When the request for plan limits fails, usually from rate limiting on the usage endpoint, `/usage` shows a failure note and whatever bars it already has. `Showing last-known usage` marks bars saved on this machine within the past 60 minutes. Mention that `r` retries.

> "The usage-credits row shows the company-wide limit."

On Team and Enterprise (Claude Code v2.1.236 or later), the row shows your own spend for the current month against any organization-set limit that applies to you. A limit covering the whole organization is left out. Without a limit of your own, you see the spend alone, and with usage credits off for you there is no row.

> "No limit means you'll see `Unlimited`."

`Unlimited` belongs to Pro, Max, and Ultra. On those plans, while usage credits are on, the row measures monthly spend against the limit you set, or shows `Unlimited` with no spend figure.

> "VS Code shows the same breakdown."

The VS Code extension's Account & usage dialog has attribution shares and recommendations with a Day and Week toggle. It omits the Loops rows, which cover `/loop` and other session-scoped scheduled tasks.